**Q: I manage developers at a county agency but haven't written code in years, so bear with me. A colleague keeps mentioning Claude Code. Who makes it, and where would my developers actually use it?**

Claude Code is made by Anthropic, which describes it as its agentic coding tool. Your developers would use it in the terminal, the command-line window on which many engineers already rely. As Anthropic explains in presenting its webinar "Claude Code for State and Local Governments," the tool runs in the developer's terminal and works directly on the repository in front of that developer. A repository, often shortened to "repo," is the collection of files that holds a project's code.